Choosing where a rule goes in Claude Code's auto mode starts with what it should do. A hard block matched on a tool pattern and applied ahead of the classifier is a `permissions.deny` rule. Rules for the classifier itself are written as plain-language descriptions in arrays, next to `"$defaults"` so the built-in ones are kept. An action that must stay blocked despite a user's request goes in `autoMode.hard_deny`. A destructive action that the user's intent may clear goes in `autoMode.soft_deny`, and an exception to a soft block goes in `autoMode.allow`.